The newest turn is one place to put fresh instructions in a Claude Fable 5.2 conversation that has already begun. The alternative is a mid-conversation system message, meaning a system message appended to the conversation, and it is an option only where mid-conversation system messages are available. Both routes avoid editing `system`, `tools`, or an earlier message. Those edits can make a resumed conversation fail the prefix check, which produces a 400 error on Claude Fable 5.2.